**API error codes added to the Anthropic C# SDK, 14 to 21 December 2026**

These five Claude API error codes entered the Anthropic C# SDK over three releases:

- `mcp_server_name_invalid` was added in 13.21.0 (2026-12-14).
- `organization_mcp_servers_disabled` was added in 13.23.0 (2026-12-18).
- `organization_media_urls_disabled` was added in 13.23.0 (2026-12-18).
- `schema_compilation_rate_limit_exceeded` was added in 13.23.0 (2026-12-18).
- `cmek_not_approved` was added to message creation in 13.24.0 (2026-12-21).